**`./scripts/test` in anthropic-sdk-python**

`./scripts/test` runs the test suite of anthropic-sdk-python, the repository of the official Python SDK for the Claude API. Besides running the tests, it starts a Steady mock server on port 4010. There is one condition on that step: the script does not start the mock server when `TEST_API_BASE_URL` is set.

```sh
./scripts/test
```